To test an off switch, the developer of a museum audio-guide app disables the team's encryption key in Azure Key Vault and sends Claude a request five minutes later. It succeeds, and she files a bug.

Nothing is broken. Her Claude Platform workspace uses a customer-managed key (CMEK), a key held in the customer's own key management service that Anthropic encrypts data with. Organizations get access through Enterprise Frontier Safeguards (in beta) or Enterprise Data Controls. After such a key is revoked or disabled, requests can keep succeeding for up to an hour; after that, requests to the workspace fail. Her test should wait out that hour before expecting failures.

This timing applies once the key has taken effect. On a workspace that was already serving traffic when the key was attached, taking effect can need up to a day.